The **App Attest** capability in Xcode is the first of two app-side steps for keyless authentication with Claude for Foundation Models, a beta Swift package. Add it to your app target under **Signing & Capabilities**. The second step is the client ID: open your app integration (the app's registration in the Claude Console), copy the `clid_...` value from its **Overview** tab, and hand it to `.appAttest(clientID:)`.

```swift
ClaudeLanguageModel(
  name: .sonnet5,
  auth: .appAttest(clientID: "clid_...")
)
```